Exports are needed for the profit and loss report (P&L) and for the payout match when the ledger connection has no report endpoint and no bank-feed endpoint. In Anthropic's small-business plugin, that describes Zoho Books. The connection still gives a register of documents (invoices, expenses, purchase orders) and bank balances, and the uncategorised count signals what needs attention. The `month-end-prep` skill accepts Zoho Books as a ledger of record on those terms and explains what needs an export in `reference/zoho-books-reconcile.md`.